**Can I tell from the feed which employee attested to a security control? I only see an `actor` blob.**

That object is the answer. For an `org_security_control_attestation_updated` activity in the Compliance API Activity Feed where `action` is `attested` and the actor's type is `user_actor`, `actor` identifies the person who recorded the attestation (their statement about the control):

```json
{
  "created_at": "2026-10-20T15:04:00.220114Z",
  "actor": {
    "type": "user_actor",
    "email_address": "priya@example.com",
    "user_id": "user_01WxYzAbCdEfGhJkMnPqRsTu",
    "ip_address": "192.0.2.34",
    "user_agent": "Mozilla/5.0..."
  },
  "action": "attested"
}
```

`user_id` and `email_address` say who it was, and the object also includes `ip_address` and `user_agent`. In this case the activity's `created_at` gives the moment they attested, so this excerpt shows priya@example.com attesting on October 20, 2026 at 15:04 UTC.